An operations engineer at a call center has a night's worth of recordings to transcribe. She wants to hand them over in one request, attach her own label and give Zoom an address to notify.

She submits a batch job to the Zoom AI Services Scribe API:

```
POST /aiservices/scribe/jobs
```

The Scribe API reference in the Zoom plugin for Claude lists three required top-level fields for this request: `input`, `output` and `config`. Three more are optional: `reference_id`, `notifications.webhook_url` and `notifications.secret`. Her label goes in `reference_id`, and the address goes in `notifications.webhook_url`, with `notifications.secret` beside it.

The response contains `job_id`, `state` and `submitted_at`, and no transcript is among those keys. She stores `job_id`, because the status, cancel and file-listing endpoints all take the job's identifier as `jobId` in their paths.